**Q: I'm a solo founder with a device idea and not much budget. Can I use Anthropic's clinical-trial-protocol skill and skip hiring specialists for the planning stage?**

The skill itself advises against that. The clinical-trial-protocol skill, published in the anthropics/healthcare GitHub repository, carries the notice "PROFESSIONAL CONSULTATION STRONGLY RECOMMENDED." It states that clinical trial protocols are complex, high-stakes documents requiring expertise across multiple disciplines. It goes on to say that professional consultation with clinical trial experts, biostatisticians and regulatory affairs specialists is essential before proceeding with clinical study planning. What the skill generates is a preliminary protocol, and its disclaimer says that the output is not medical, legal or regulatory advice.